An analyst is joining the forecasting team at an energy company on Monday. Ingrid, the team's technical lead, wants to see who is already in the team's area of the company's Claude organization and then add the newcomer.

That area is a workspace, and the Claude API exposes its membership at one path with two methods:

```
GET  /v1/organizations/workspaces/{workspace_id}/members
POST /v1/organizations/workspaces/{workspace_id}/members
```

List Workspace Members, the `GET`, lists the members of the workspace identified by `workspace_id`. Create Workspace Member, the `POST` to the same path, creates a workspace member. Ingrid runs the list to confirm that the analyst is absent and then sends the `POST`. These calls concern one workspace, while the organization's members as a whole are listed by List Users at `GET /v1/organizations/users`.